**What decides where a proxy-held secret may go**

Claude Code's self-hosted Agent Proxy refuses a bare `*` as a destination for a secret, and it also refuses wildcards over some shared domains. Accepted items are exact hosts containing a dot, like `api.example.com`, and `*.` plus a domain you control with two or more labels. Avoid wildcards over any domain open to public name registration. The credential's own hosts don't set this boundary. It comes from `allowed_hosts`, which each secrets file entry must include.